**A logging function meets an unexpected block**

Picture a logger written for Claude API responses with thinking enabled. Its author added a branch for thinking blocks, considered the job finished, and later found a response holding thinking-related content that the branch did not match. The gap comes from counting one kind of block where Claude Platform has two. Besides the thinking block, a response produced with thinking in use can contain a redacted thinking block, and the logger needs a case for it as well.